**Annotated prompt: the slow-command reminder for Claude Opus 5.6**

Claude Opus 5.6 can spend a long time on tests, builds, and scripts. An application that calls the Claude API directly can answer with this reminder:

```text
One of your commands was slow. From now on, make slow commands finish sooner. Still run every test and check you normally would, just as often, including the slow ones. Split slow commands, such as test suites, into parts that don't depend on each other and run them at the same time in one tool call. When you write a script to check or measure something, make it finish in about a minute, unless you need a longer run to get a reliable answer. Don't save time in a way that could overload the computer, damage the user's project, or make the results less reliable. Before deleting something you didn't create, look at what it contains, and ask first if it holds anything the user didn't mention. Still ask for authorization when you normally would, and keep working if the user asked you to.
```

*Sentences three to five* locate the savings. Coverage stays fixed: slow tests run as often as before. Time comes from splitting a command into independent parts that run together in a single tool call, and from short checking scripts, with an exception when reliability needs a longer run.

*Sentences six to eight* are the brakes. Speed may not come at the expense of the machine, the project, or trustworthy results. Anything the model didn't create gets inspected before deletion, unexpected contents prompt a question, and normal authorization requests continue. If the user asked the model to keep working, it does.

*Delivery* matters as much as wording. Send the text as a system message in the conversation after any command that exceeds 15 seconds, at most once per minute, and never remove sent copies from the history. Delivered this way it cut average time by about 15 percent in Anthropic's testing, with similar quality and slightly higher cost. Placed in the system prompt, it saved about 8 percent.